**Q: We're about to put Claude Tag in a few Slack channels. Can Claude reach anything on the internet from there, or is it locked down?**

It's locked down by default. When a Claude Tag channel session runs in an Anthropic-hosted environment, outbound traffic from its sandbox is default-deny, meaning a host is unreachable unless something allows it. Three allow layers can do that:

- the allowed websites set on a credential
- the allowed domains that apply to the channel
- the network access setting of the environment that the scope's sessions run on

A match in any one layer is enough for the request to go out. GitHub API requests and git operations are the exception, because these three layers don't govern them.